Screen share events reach application code in the Zoom Windows Meeting SDK through a listener registered with the share controller. Registration, as the Zoom plugin in anthropics/knowledge-work-plugins shows it, means fetching the controller from the meeting service and then passing it a listener object:

```cpp
IMeetingShareController* shareCtrl = meetingService->GetMeetingShareController();
shareCtrl->SetEvent(new ShareEventListener());
```

Here `ShareEventListener` is the plugin's example listener for sharing status changes. The method that attaches it is `SetEvent`, called on the `IMeetingShareController` that `GetMeetingShareController()` returns.